**Reference card: starting a preserved-thinking triage from `kind`**

A replayed `thinking` block on Claude Fable 5.1 must pass the prefix check, which asks whether the conversation before the block is unchanged. A failure is a prefix break, and it comes with a coarse label, `kind`, and a finer one, `pattern`. The Claude API's diagnosis header and the request-diff script `prefix_diff.py` use the same pattern words.

| `kind` | Patterns under it |
|---|---|
| `system_changed` | `system_rerendered` |
| `tools_changed` | `tool_set_changed`, `tool_schema_changed` |
| `multiple` | `system_and_tools_changed` |
| `blocks_removed` | `rolling_truncation`, `tail_kept`, `first_message_rewritten` |
| `blocks_modified` | `first_message_rewritten` |
| `blocks_replaced` | `compaction_summary` |

The card covers these eight patterns; other patterns share some of the kinds. Two more signals narrow the cause: the attribution line that `prefix_diff.py` prints, and the scan lead, a heuristic pointer into the code reported by `--scan`.

With `blocks_removed`, check whether the first message survived. `messages[0..k] removed` means the oldest turns went whole, as with `messages[-N:]`, which is `rolling_truncation`. `messages[i..j] removed` with `messages[0]` intact and the newest turns verbatim is `tail_kept`, produced by keep-tail compaction or keep-first truncation.

With `blocks_replaced`, expect `messages[i..j] replaced by 1 message(s)`: a shorter summary took the place of older turns and the tail stayed, usually through `summarize(messages[:-k])` plus `messages[-k:]`. Trust the kind and the attribution lines over the header's word here, since one summary-plus-tail routine can come back as `tail_kept`, `compaction_summary` or `unknown` according to how much it removed.

The usual remedy is to append instead of editing. Client-side truncation and compaction are the exception: unless the `compact-2026-09-04` beta is in use, no client-side form keeps the thinking.